A message with a subject such as `[P1 - High] Bug Report: Search - Results page is blank` arriving at `engineering@company.com` matches the pattern that the email-agent demo (anthropics/claude-agent-sdk-demos) uses for forwarded bugs. Priority comes first in brackets, then the affected feature, then the customer's own subject line. The address is fixed in the TypeScript code, so every run goes to the same place. The handler of the one-click action `forward_bugs_to_engineering` sends it with `context.sendEmail`.

```typescript
await context.sendEmail({
  to: engineeringTeam, // "engineering@company.com"
  subject: `[${priority}] Bug Report: ${affectedFeature} - ${email.subject}`,
  body: forwardBody
});
```